Handover notes for a patent-search assistant say that the departed engineer "tested it on mythos preview" and recommend the same model for the production launch. The new owner wants to know which ID belongs in the release build.

For a request phrased as "mythos preview", the Claude API model to use is Claude Mythos 5.2, `claude-mythos-5-2`, the successor to `claude-mythos-preview`. Claude Mythos Preview is deprecated, meaning it is retiring soon, with the date still to be announced. That status applies to the Claude API, Claude Platform on AWS, Claude Models on Google Cloud (Anthropic managed) and Microsoft Foundry, while Amazon Bedrock and Claude Models on Google Cloud (Google managed) set their own schedules.

One condition carries weight for the launch: `claude-mythos-5-2` is for verified organizations only. If the company is not verified, the release build uses Claude Fable 5.2, `claude-fable-5-2`.